Cross-origin isolation, the condition for using the shared-memory API SharedArrayBuffer, takes two response headers when a Zoom Meeting SDK Web app follows the recommended method in Anthropic's knowledge-work-plugins Zoom plugin. For one web server, the plugin's configuration writes them as `add_header Cross-Origin-Opener-Policy "same-origin" always;` and `add_header Cross-Origin-Embedder-Policy "require-corp" always;`, both within the `location /` block of a `server` definition. That server is nginx.